A `CLAUDE.md` instruction can load in Claude Code and still go unfollowed. Once `/context` confirms the file is in the context window, the likely problem is how the instruction is written rather than whether it loaded. Adherence drops in three situations: the instruction is vague enough to interpret multiple ways, two files give conflicting direction, or the file has grown long enough that individual rules get less attention.